Plugins can be uninstalled as a side effect when the Claude Code marketplace they came from is removed. To see which installed plugins are affected while you can still back out, do the removal in the `/plugin` panel: on the **Marketplaces** tab, **Remove marketplace** names those plugins ahead of the confirmation step.